So that neither side attempts an unsupported operation, Model Context Protocol (MCP) clients and servers announce what they can do. The announcement covers the primitives that each can handle (tools, resources, prompts) and the availability of change notifications. In protocol version `2026-07-28`, the two sides use different places for it. A server answers `server/discover` with a `capabilities` object, whereas a client repeats its declaration on each request, inside `_meta`, under the key `io.modelcontextprotocol/clientCapabilities`.